**No glycans, no membrane, no PD-L2**

Glycans, a membrane and a related protein to be selective against are all absent from the target used in the binder-gauntlet practice run (repository anthropics/life-sciences). The sample README describes it as "the bare domain: no glycans, no membrane, no PD-L2 to be selective against". PD-L2 is the closest paralogue of the target. The domain that binders are designed against is the N-terminal IgV domain of human PD-L1.